# Troubleshooting credentials in the Anthropic Rust SDK

These entries cover the credential search that the builder's `build` method performs when `ANTHROPIC_API_KEY` and `ANTHROPIC_AUTH_TOKEN` are both unset.

**`build` returns `ConfigError::Credentials`.**
Look at `ANTHROPIC_PROFILE`. The profile it names is the first thing the search tries, ahead of a workload identity and the active profile, and this error is returned when that profile cannot be used. Correct the name or the profile, or unset the variable so that the later steps apply.

**`build` succeeds, but requests fail.**
Search problems other than an unusable named profile are not reported by `build`. They surface in the requests that need a token. One example is a machine that has no active profile and lacks some of the variables for a workload identity. Confirm that `ANTHROPIC_FEDERATION_RULE_ID`, `ANTHROPIC_ORGANIZATION_ID` and one of `ANTHROPIC_IDENTITY_TOKEN_FILE` or `ANTHROPIC_IDENTITY_TOKEN` are set.

**The profile or workload identity is ignored.**
Read the code that configures the builder. Once a credential is set there, the SDK does not search, whatever `ANTHROPIC_PROFILE` or the workload identity variables say.

**The profile's base URL is not being used.**
Check for an authentication header. If `authorization`, `api-key` or `x-api-key` is set with the builder's `default_header` method or in the `ANTHROPIC_CUSTOM_HEADERS` environment variable, the search is skipped, and a profile's base URL is dropped along with it. Remove the header to get the profile's credential and base URL back.